The Sale & Profit Check for Etsy plugin, listed in the Claude marketplace, helps Etsy sellers check profit before a sale. It includes one connector and five skills. The connector is Makebox, which connects to mcp.makebox.ai. The skills are named check-sale-profit, choose-sale-dates, find-discount-limit, price-change-check and profit-by-listing.